# Worked example: who gets which Claude Code configuration

Dana, an Owner of an Enterprise organization without HIPAA enabled, is giving two groups their own Claude Code server-managed settings. On claude.ai she opens **Organization settings > Claude Code > Managed settings** and clicks **Add configuration** once per group, picking the group and a starting point each time. She starts both from a copy of the organization-wide configuration so that members keep their existing settings, then edits a few and saves.

Contractors gets a shorter `availableModels` list. Research gets looser rules, so for it Dana picks a group synced by the identity provider, which prevents people from adding themselves in the admin console. She ranks Contractors above Research and sets a catch-all, the configuration for anyone who matches no group configuration.

Before switching modes, she searches for members under **Check effective settings** at the bottom of the page, covering each group, an overlap, and a non-match:

| Member | Groups | Would receive |
| :- | :- | :- |
| Ali | Contractors | Contractors |
| Bea | Research | Research |
| Cho | Both | Contractors, the higher-ranked |
| Dev | Neither | Catch-all |

Each person gets one configuration at most, identical on every device. If the Research group were later deleted, Bea would fall to the catch-all.

Ali's shorter model list holds in local Claude Code sessions. In cloud sessions Ali is held to the catch-all's `availableModels` list instead. Had Dana left `availableModels` out of the catch-all, that list wouldn't limit members in cloud sessions. Had she set no catch-all, cloud sessions would use the organization-wide configuration's list, even in group-based mode.